**Does the citations setting go inside `source`? I have an uploaded text file and want Claude's citations turned on.**

It goes outside `source`, at the top level of the `document` block. For a PDF or text file uploaded through the Claude Files API, add `"citations": {"enabled": true}` there. Two more optional fields live at that same level: `title`, a string that names the document, and `context`, a string that describes it.

```json
{
  "type": "document",
  "source": {
    "type": "file",
    "file_id": "file_011CNha8iCJcU1wXNR6q4V8w"
  },
  "title": "Planning meeting transcript",
  "context": "Transcript of the team's spring planning meeting",
  "citations": { "enabled": true }
}
```

In this Messages API block, `source` holds just the file reference. All three extras are optional, so you can enable citations without supplying a title or context.